Managed Agents is the API that carries support for self-hosted workers, the processes that claim queued sessions for a self-hosted sandbox. It is listed with beta status on two platforms, the Claude API and Claude Platform on AWS. On each of them, that support covers all models, including `claude-opus-5-5`, `claude-sonnet-5` and `claude-haiku-5-5`. The required beta header is `managed-agents-2026-04-01`.